# How to handle webhook retries in the claude-quickstarts Slack bridge

The Slack × Claude Managed Agents bridge in `claude-quickstarts` receives two kinds of webhook: Slack events at `/slack/events` and Anthropic session events at `/managed-agents/webhook`. Both senders retry, so the handlers follow these rules.

**1. Convert the headers before unwrapping.** The Anthropic SDK call `client.beta.webhooks.unwrap(body, {headers})` wants a plain `Record<string, string>`, not a fetch `Headers` object. Build the map with:

```ts
Object.fromEntries(req.headers)
```

**2. Dedupe on both identifiers.** Anthropic retries a failed delivery with the same top-level `event.id`, which makes it the idempotency key. Slack retries with the same `event_id`, found inside the body. Track both.

**3. Mark an Anthropic id as handled only after handling has finished.** If the handler threw, the retry has to be processed. Otherwise the agent's reply is lost.

**4. Answer 503 to a duplicate that overlaps the first attempt.** When the same Anthropic event arrives while the first attempt is still running, the bridge returns 503 rather than 204. A 204 would mark the event delivered while its outcome is still unknown.

**5. Answer 2xx once the event is handled or ignored.** An event that you deliberately ignore still gets a 2xx. Any other response triggers a retry, and about 20 consecutive Anthropic failures auto-disable the endpoint.

Rules 4 and 5 work together: because a non-2xx response triggers a retry, the 503 keeps the event open, and a 2xx is sent only when the outcome is settled.